**Q: Agent Battle viewer is just blank blue once the bot is underground. Why?**

This is a known issue listed in the README of Anthropic's Agent Battle Minecraft workshop. The cause is prismarine-viewer issue #250: it doesn't render y<0, and the bot starts at y=-40.

Running `npm install` applies a postinstall patch for it. If you have an old `node_modules`, apply the patch by hand and restart:

```bash
(cd bot && node patch-viewer.cjs) && ./setup.sh --restart
```

After that, hard-refresh the browser page (Cmd-Shift-R). The HUD overlay works regardless of the rendering problem, so it remains usable while the camera view is blank.